Rafael coordinates volunteers for a city marathon. His Claude project has grown with course maps, shift schedules and vendor agreements, and it now shows that it has switched to a different mode. With race week coming, he worries that he can no longer swap in the revised map or delete last year's schedule.

The project has retrieval augmented generation (RAG) enabled, and working in it feels much like working in a regular project. Rafael can still upload documents, images, and other files, ask questions about his project knowledge, refer to specific documents or information, and add or remove content at any time. The main difference he will notice is that Claude uses a project knowledge search tool when it needs to find relevant information in his uploads. RAG for projects is offered on Pro, Max, Ultra, Team, and Enterprise plans.